# Where the work happens in a Managed Agents self-hosted sandbox

A Claude Managed Agents environment determines where an agent's tools execute. With `config.type: "cloud"`, Anthropic runs the container. With `config.type: "self_hosted"`, responsibility is divided: the agent loop remains on Anthropic's orchestration layer, while bash commands, file operations and code run inside a container on infrastructure you control. The container's filesystem contents and the sandbox's network egress stay in your environment.

Several kinds of data still cross that line. The model has to see what a tool did before it can continue, so tool inputs and outputs flow to Anthropic's control plane. A file sits on your disk, but when a tool reads it and returns its text, that text is tool output and travels to Anthropic.

Skills and memory move in the other direction first. Anthropic stores the agent's skills and the contents of any attached memory stores, and copies them into your sandbox for the session. Changes to memory then sync back.

Two tools do not relocate at all. `web_search` and `web_fetch` run on Anthropic's servers in both `cloud` and `self_hosted` environments. They are governed in the agent toolset, where you can turn them off or limit them with `allowed_domains` or `blocked_domains`.

The link between the two sides is opened only from yours. A worker, the process you run to pick up work and execute tools, long-polls Anthropic's work queue. Anthropic never dials into your network, so connectivity is outbound-only.